An interactive caller editing an agent in Claude Managed Agents usually wants the edit to go through only if nobody has changed the agent since it was read. That check is called optimistic concurrency, and it is the recommended default. The alternative is an unconditional update with no check. What chooses between them is the optional `version` field in `POST /v1/agents/{id}`: send a value >= 1 to get the check, or omit the field to skip it.